**`--system-prompt-snapshot` in the Claude Code CLI**

`--system-prompt-snapshot` sets whether Claude Code reuses a conversation's system prompt or rebuilds it. The flag requires Claude Code v2.1.257 or later and takes `on` or `off`. With `on`, the default, Claude Code reuses the prompt recorded on the conversation's first request, where recording applies. With `off`, it builds the prompt again for every request.

```bash
claude --append-system-prompt "Draft rules" --system-prompt-snapshot off
```

The `off` value helps while you iterate on `--append-system-prompt` text across `--continue` runs.